A developer on a podcast-editing product is logging everything that passes between her app and its show-notes agent. She wants to file log entries into groups and has started writing a lookup table by hand, one row per type.

For Claude Managed Agents (beta), the names already carry the grouping. Event type strings follow a `{domain}.{action}` convention: the part before the dot is the domain and the part after it is the action. In `user.message` the domain is `user`, in `agent.message` it is `agent`, and in `session.error` it is `session`. In Python she can split such a string:

```python
domain, action = "session.error".split(".", 1)
```

Her code should not assume that every value of `event.type` on a stream contains a dot, since the delta preview types `event_start` and `event_delta` have none.